**How do I get Claude Code onto a self-hosted runner VM? I have no container, only a plain Ubuntu machine.**

The example setup for runners behind the self-hosted Agent Proxy (public beta) targets Debian or Ubuntu on x86-64 and reuses the commands that build the runner container image. As root on the VM, look up the release to install:

```bash
CLAUDE_CODE_VERSION=$(curl -fsSL https://downloads.claude.ai/claude-code-releases/latest)
```

Stay in that same shell and run the commands from the `RUN` lines used to build the runner image. They install the binary at `/usr/local/bin/claude`, owned by root. Claude Code is part of the VM image, so a later update means rebuilding that image.